**Q: At what point does a customer-held bucket actually get detached during EFS offboarding?**

When you archive the linked workspace. Moving a customer's traffic off Enterprise Frontier Safeguards (EFS) on Claude Platform leaves their bucket and any key attached to the workspace linked to their user profile. Archiving that workspace is the action that detaches the bucket, and it can't be undone.

The detachment also affects your timeline if you plan to delete the user profile. Where a bucket was attached, wait 3 hours after archiving, since the API refuses the delete request until then. Before archiving, let open Safety Cases close, because Anthropic might not read a response once the bucket is detached, and download or delete the workspace's files while you still can.